`claude-opus-5-5` was added to the Anthropic Go SDK in version 1.75.0 (2026-09-22), together with support for inline tool definitions and MCP tool-list pinning (beta). `claude-sonnet-5-5` came in the next release, version 1.76.0 (2026-09-28), which also added the `between_tools` thinking type.